**Claude rejects my request as bad and I can't see why. What do I catch in TypeScript, and where are the details?**

Catch `Anthropic.BadRequestError`, the class that the Claude TypeScript SDK uses for a bad request, and log its `error.message` to read the details.

```typescript
try {
  await client.messages.create({
    model: "claude-opus-5-6",
    max_tokens: 16000,
    messages,
  });
} catch (error) {
  if (error instanceof Anthropic.BadRequestError) {
    console.error("Bad request:", error.message);
  }
}
```

Identify the failure by its class and treat the message as text for your logs; don't run string matching on it to decide the error type. `BadRequestError` extends `Anthropic.APIError`, which gives it the typed `status` field and means its check must come before any check for the base class.